A `nil` check no longer protects Ruby code that asks a beta user or assistant message for its `clear_at` or `output_config`. That pattern depended on the earlier behavior of the Claude API Ruby SDK, where both methods returned `nil` for those roles. With v2 (API version `2026-10-21`) the call itself fails with a `NoMethodError`. Test the class first, since both methods exist only on `BetaSystemMessageParam`:

```ruby
system_messages = messages.grep(Anthropic::Beta::BetaSystemMessageParam)
system_messages.map(&:clear_at)
```